A meeting notes app lets each workspace pick its model: some choose `claude-sonnet-5-5`, others `claude-opus-4-8` or `claude-fable-5-1`. Several business customers want the AI charges moved onto their own Anthropic accounts, and the developer has started sketching a lookup table of which models would allow that.

The table is unnecessary. Linked billing, the Claude Platform OAuth feature that bills a request to a customer's own Claude organization, is offered on the Claude API through the Messages API (`/v1/messages`) with beta status, and the beta covers all models.

The app can keep its model picker and mark a workspace's Messages API requests with the `billing_policy` field, adding the `user-profiles-billing-2026-10-01` beta header to those requests. One limit still holds: these requests run in the app's organization, so the app's own model access and rate limits apply to them.